Claude for Outlook needs a short first step from each team member once an admin has deployed it through the Microsoft 365 Admin Center. The person opens Outlook, opens any email, selects the Claude button, and signs in with their Claude credentials. Each Outlook client puts the button, which is labeled Claude, in a different place.